The front-office manager of a specialty medical practice spends her mornings on a pile of incoming faxes, working out which patient each one belongs to and typing the details into the record. She asks whether software exists for this chore.

Insight Health builds MagicDocs, an AI referral coordinator for specialty medical practices. It reads inbound patient documents, including faxes, referrals, prior-authorization requests, labs, and medical records. From each one it extracts the clinical details, matches the document to the right patient, and writes structured data into the EHR, the electronic health record. Anthropic profiled the company in its September 2026 article on how healthcare organizations use Claude Tag, which said Insight Health served 1,100+ practices across 56 specialties at that time.